# Troubleshooting: messages missing or repeated after a failed turn (SDK message thread helper, beta)

The SDK thread helper manages Claude API message threads, a beta feature that keeps a conversation on the server so later requests send only new messages. After some failed turns, the helper's conversation differs from what you might expect.

**Symptom: the message you just sent is gone after a refusal.**
This is intended. You receive the `stop_reason: "refusal"` response normally, but the helper discards that turn and takes back the messages passed to that call. The following turn is a create request, which starts a new thread from the conversation as it stood before the refused turn. Send a rephrased message.

**Symptom: rephrasing doesn't remove the problem content.**
Check for *staged* messages: those added with `thread.append(...)` (`thread.Append(...)` in C# and Go, `$thread->append(...)` in PHP) or supplied when the helper was created. A refusal leaves them staged, so the next create request includes them again. If one of them led to the refusal, start a new thread from the helper's params (`thread.params` in Python) without it.

**Symptom: input vanished after a refused compaction summary.**
With compaction at a token threshold, offered for threads on the Claude API, Claude Platform on AWS and Claude in Microsoft Foundry, the API writes a summary in a `compaction` block. When `stop_reason` is `"refusal"`, the helper takes back that call's messages, so put them in your next request. Before starting a thread from a lone `compaction` block in an `assistant` message, confirm that its `content` is not `null`.

**Symptom: messages disappeared after an API error.**
A call that fails before any response starts makes the helper drop the messages you gave it. Send them again. With async tools, a replay resends a `tool_result` block with `status: "running"`, and any later block for that call, unchanged.